**Which tools locate and profile Datarails finance data for Claude?**

Profiling finance data from Claude is covered by two tools, `profile_categorical_fields` and `profile_numeric_fields`. Locating and reading the data involves tools including `list_data_models`, `list_business_metrics`, `list_aliased_fields` and `get_fields_by_id`, along with `get_data_by_alias` and `get_data_by_id`. All eight are among the 24 tools listed for the Datarails FinanceOS connector, a Claude marketplace plugin that reads a company's consolidated financial data without creating, modifying or deleting it.